An engineer at a company on Claude Enterprise (claude.ai) might find sample code that calls `/v1/organizations/cost_report` and try to reuse it. That endpoint belongs to the legacy Usage and Cost API, which Enterprise organizations cannot use. Their data comes from either the beta Usage and Cost Analytics API or the legacy cost and usage endpoints in the Claude Enterprise Analytics API. The credential that both of those take from an Enterprise organization is the Analytics API key.